Tool use survives the move to asynchronous batch processing on the Claude API, with one gap: async tools, namely the wait tool and `status` on a `tool_result`, are excluded. Vision and caching remain usable, as do most other Messages API features. Setting `max_tokens: 0`, `fallbacks`, `speed` or `stream` is not permitted. Those are the exceptions for requests sent through the Message Batches API.